Museum audio-guide scripts are produced in two modes at a small studio. Editors request single rewrites live through the Claude Messages API, and a weekend job regenerates whole collections through the Message Batches API, drawing on exhibit notes uploaded with the Files API. The developer labels all of it "staff views logged" in her architecture notes.

The label is too broad. Access Transparency, which gives eligible customers an `anthropic_access` activity in the Compliance API Activity Feed when an Anthropic employee views covered content, excludes anything that zero data retention (ZDR) does not cover. The Files API, the Message Batches API and Anthropic-hosted stateful applications are all outside it.

She removes the label from the weekend job and the uploads. For the live rewrites, she checks the features they use against the feature eligibility table in Anthropic's data retention guide, which marks the ZDR-eligible ones.